**`userUsageReport.list` and `userCostReport.list` (Anthropic TypeScript SDK, beta)**

`client.beta.organization.analytics.userUsageReport.list({ ...params })` is the user-level usage report in the Anthropic TypeScript SDK: it calls GET /v1/organizations/analytics/user_usage_report and returns `BetaAnalyticsUsageUsersItemsReportPageCursor`. Its cost counterpart, `client.beta.organization.analytics.userCostReport.list({ ...params })`, calls GET /v1/organizations/analytics/user_cost_report and returns `BetaAnalyticsCostUsersItemsReportPageCursor`. Both methods are part of the beta organization analytics resource.

```ts
client.beta.organization.analytics.userUsageReport.list({ ...params })
// -> BetaAnalyticsUsageUsersItemsReportPageCursor
client.beta.organization.analytics.userCostReport.list({ ...params })
// -> BetaAnalyticsCostUsersItemsReportPageCursor
```